A language-tutoring app has dozens of lesson transcripts from its Claude Managed Agents sessions. The developer wants the tutor's accumulated notes tidied and is tempted to submit every transcript at once, without knowing whether the result will be any good.

Dreams, in research preview, handle this: a dream reads a memory store plus 1 to 100 past sessions and produces a new, reorganized store. Cost grows roughly linearly with how many input sessions there are and how long they run, so the recommended approach is a small first batch. In Python:

```python
dream = client.beta.dreams.create(
    inputs=[
        {"type": "memory_store", "memory_store_id": store_id},
        {"type": "sessions", "session_ids": [session_a, session_b]},
    ],
    model="claude-opus-5-6",
    instructions="Focus on recurring grammar mistakes; ignore small talk.",
)
```

Once the dream completes, he reviews the output store in the Claude Console. He adds more sessions to later dreams when the curation quality satisfies him.